The entry for the flight-log tool is gone from a drone-survey company's reporting agent and its subagents, and new calls fail. The developer asks whether the ticket can be closed.

Not yet. With workload authorization grants (beta), self-hosted Claude Managed Agents servers obtain and hold OAuth access tokens for agents, so three steps remain:

1. Have the authorization server refuse the agent and those subagents, and revoke their tokens.
2. Restart the servers. Until all have restarted, a held token works again if the MCP server's entry comes back.
3. Revoke any other vault credential for that MCP server where it was issued.

The `wag` credential and its vault are left in place throughout. The procedure stops the agent and not its author, who can still use other allowed agents.